**Am I right that the GitHub plugin for Claude Code only sees the one repository I'm currently working in?**

That's mistaken. The plugin works across all the repositories you have access to. In any of them, it lets you browse code, analyze commits and understand how the project is structured. Repository search is supported as well, and one suggested prompt is "Search for repositories about machine learning". If you have access to a teammate's repository, for instance, you can ask Claude Code through the GitHub plugin to look at its commits or explain its structure, because that repository falls within your access.